**Q: Launch is coming up. I figured that registering the OAuth app makes Claude sign-in live for everybody. Anything else to do?**

Yes, there is a publishing step with a review. In Sign in with Claude (beta), a newly registered OAuth app starts in testing, and in that state only its test users can sign in. Opening it to any Claude user takes two actions: you publish the app, and Anthropic reviews it. Put both on your launch plan, because registration alone leaves the public unable to use the Claude option. Until then, try the flow with the app's test users. Note also that the beta might not be suitable for production use.